**Delivering an elicitation for a waiting MCP task**

An echo tool running as a Task needs a string from the user, so the server describes an elicitation, a prompt that the client presents to the user. In SEP-2322, the Model Context Protocol proposal on Multi Round-Trip Requests (2026-02-03), the description sits under a name:

```json
"echo_input": {
  "method": "elicitation/create",
  "params": {
    "mode": "form",
    "message": "Please provide the input string to echo back",
    "requestedSchema": {
      "type": "object",
      "properties": { "input": { "type": "string" } },
      "required": ["input"]
    }
  }
}
```

The enclosing `tasks/result` response sets `resultType` to `input_required` and gives the `taskId` in `_meta` under `io.modelcontextprotocol/related-task`. The map holding such entries is `inputRequests`. Changes made after finalization appear only in the current specification.